**Briefing: the Checkout.com plugin in the Claude marketplace**

The Claude marketplace on claude.com carries a plugin named Checkout.com. Its one-line summary reads "Investigate, troubleshoot, and understand payment operations." Users add it by following the "Add to Claude" link on the listing page, which opens in a new tab.

The listing refers to the integration as the Checkout.com MCP and says that it provides direct access to documentation, guidance and operational tools. Two jobs are named for that access: onboarding, and investigating payments in natural language.

What a user can reach falls into two areas. One is reference material, namely Checkout.com's documentation and its API schemas. The other is the user's own Production account, where the MCP can look up payment details, payment history, entities and processing channels. The listing marks this Production account access as read-only.

Twelve tools are listed for the plugin, and their name prefixes sort them into two groups. Eight begin with `developer-documentation___`, and the remaining four begin with `payment-actions___`. In each case three underscores separate the prefix from the rest of the tool name.

Key points:

- Where it is listed: the Claude marketplace on claude.com
- How it is added: the "Add to Claude" link
- Production account access: read-only
- Tool count: 12, split eight and four